"Where is her name stored?" asks the manager of a public library, watching a demo of the new help-desk chat. The answer is in the library's own program. The Claude Messages API is stateless, and an application that does not use a message thread resends the whole history. The demo does so with a class on top of the Anthropic Python SDK:

```python
import anthropic

class ConversationManager:
    def __init__(self, client: anthropic.Anthropic, model: str, system: str = None):
        self.client = client
        self.model = model
        self.system = system
        self.messages = []

    def send(self, user_message: str) -> str:
        self.messages.append({"role": "user", "content": user_message})
        response = self.client.messages.create(
            model=self.model,
            max_tokens=16000,
            system=self.system,
            messages=self.messages,
        )
        reply = next((b.text for b in response.content if b.type == "text"), "")
        self.messages.append({"role": "assistant", "content": reply})
        return reply

conversation = ConversationManager(
    client=anthropic.Anthropic(),
    model="claude-opus-5-6",
    system="You are a helpful assistant."
)
response1 = conversation.send("My name is Alice.")
response2 = conversation.send("What's my name?")
```

`claude-opus-5-6` recalls "Alice" because the second request contains the first message, the first reply and the new question together.